P0, also called Must-Have, is the top requirement tier in the write-spec skill of Anthropic's product-management plugin, which writes feature specs and product requirements documents. The skill supplies a single test for deciding whether a requirement belongs in that tier: "If we cut this, does the feature still solve the core problem?" When the answer is no, the requirement is P0, meaning the feature cannot ship without it.